Connected GitHub organizations, in the Claude Tag API's rules for Bundle repositories, meet conditions that vary by host. On github.com, the organization has Claude's GitHub App installed and is connected in claude.ai. On a GitHub Enterprise host that's set up in claude.ai, the organization has that host's GitHub App installed. A personal account doesn't count, and neither does a suspended installation. The API is in beta, for Claude Enterprise organizations only.